The developer of a plugin review queue at a semiconductor supplier hides the "open files" button for any build that members are not allowed to receive, assuming those files are locked. Reviewers end up emailing authors for copies.

The button can stay. In the Plugins API, `GET /v1/organizations/plugins/{plugin_id}/versions/{version}/content` returns a version's files as the stored `.zip` archive, with `Content-Type: application/zip`. The archive is returned whatever its content-scan result, the outcome shown in the version's `content_scan` field. Admins can therefore inspect versions that are withheld from members.

Pass a version ID as `{version}`, since `latest` is not accepted on this endpoint, and check that the saved archive opens. The request needs an Enterprise Admin API key with the `read:plugins` scope. The Plugins API is offered only to Claude Enterprise organizations, which rules out Claude Console organizations, and it is not available with HIPAA readiness enabled.